**Anthropic Interviewer: what it is and why Anthropic runs it**

Anthropic Interviewer is a research survey tool from Anthropic. It is powered by Claude, and its job is to conduct detailed user research interviews automatically and at scale. In other words, the tool itself carries out the interview with a user, and it can do so across a large number of users.

The responses that people give in these interviews serve two purposes. The first concerns Anthropic's own users: their answers enable Anthropic to understand what they want and what they need. The second purpose is wider in scope. The responses supply data for the analysis of AI's societal and economic impacts, meaning the effects that AI has on society and on the economy.

Availability depends on the kind of product a person uses. Anthropic Interviewer runs on three Claude plans: Free, Pro and Max. It is not currently available for Anthropic's commercial products, a group that includes Claude for Work and the Anthropic API. A person with a Claude Pro subscription is therefore on a plan where the tool runs, and so is a person on Claude Free or Claude Max. A developer who works with Claude through the Anthropic API, or a team that uses Claude for Work, is using a product where Anthropic Interviewer is not currently offered.